`st.session_state.messages[2:]` is the slice that the display loop reads in the Python Streamlit app of Anthropic's Claude support example. It skips two seeded entries, so the customer never sees them: a user turn holding `TASK_SPECIFIC_INSTRUCTIONS` and an assistant turn that says `"Understood"`. The app creates the pair only if `"messages"` is absent from session state.

```python
if "messages" not in st.session_state:
    st.session_state.messages = [
        {"role": "user", "content": TASK_SPECIFIC_INSTRUCTIONS},
        {"role": "assistant", "content": "Understood"},
    ]
```